Before any workspace file is written in the litigation-legal plugin, the user is meant to see what changed and confirm it. Earlier still, as step one, Claude is directed to open `~/.claude/plugins/config/claude-for-legal/litigation-legal/CLAUDE.md`, the practice-level profile, and verify that its `## Matter workspaces` section has been filled in. Both requirements appear in the numbered instructions of the `matter-workspace` skill in Anthropic's claude-for-legal repository.